Claude Code, monthly API credits, and priority access to new models and features come with more than one Claude plan. Anthropic's changelog entry of October 30, 2026 lists all three as included in two plans, so they are not what separates one from the other. Those two plans are Max and Ultra, the latter known before that date as Max 20x.